**Decision guide: choosing a Statement Auditor component**

The Statement Auditor plugin in the Claude marketplace includes four components: audit-xls, nav-tieout, xlsx-author and statement-auditor. This guide covers the choice among the first three, starting from the task at hand.

**The concern is whether a spreadsheet is correct.** Choose audit-xls, which audits a spreadsheet for formula accuracy, errors and common mistakes. Its scope then has to be set. It can work on a selected range, on a single sheet or on the entire model, including financial-model integrity checks such as BS balance (BS stands for balance sheet).

**The concern is whether a statement agrees with the fund's figures.** Choose nav-tieout. It ties an LP (limited partner) statement to the fund's NAV (net asset value) pack. The component recomputes the LP's capital account from the NAV components, and any line that doesn't agree is flagged. It is meant for use before LP statements are distributed.

**The need is a spreadsheet file, and no Office app is open.** Choose xlsx-author. It works headless, which here means that it produces a .xlsx file on disk instead of driving a live Excel workbook. The marketplace listing intends it for managed-agent sessions with no open Office app.

The first two choices are checks with different objects: audit-xls examines a spreadsheet's formulas and errors, while nav-tieout compares an LP statement with the NAV pack. The third choice, xlsx-author, writes a file.